**Your server's role in an MCP application with Claude**

Your own server, in an application that uses the Model Context Protocol (MCP) with Claude, contains the MCP client and is also the component that sends requests to Claude. The MCP client inside it exchanges messages with the MCP server, which provides the tools. Neither the MCP client nor the MCP server makes requests to Claude. The initial request with the user's question and the follow-up request with the tool results both come from your server.